**The journey of one request: built, sent, traced, read**

Follow a single Claude API call through a Java application that uses the Anthropic Java SDK and wants context editing, which is a beta feature.

**At startup.** The application registers an OpenTelemetry tracer provider. This step decides whether the call is traced: when a provider is registered, the SDK emits one span per request that it sends.

**While building.** The parameters come from a builder. Along with the model, the token limit and the user message, the builder receives a beta header, the value that enables a particular beta feature. It is passed with `.addBeta()`, and the constant for context editing is `AnthropicBeta.CONTEXT_MANAGEMENT_2025_06_27`.

**On sending.** Most beta API features sit behind the client's `beta()` method, so the call chain begins with `client.beta()`:

```java
import com.anthropic.models.beta.AnthropicBeta;
import com.anthropic.models.beta.messages.BetaMessage;
import com.anthropic.models.beta.messages.MessageCreateParams;
// ...
AnthropicClient client = AnthropicOkHttpClient.fromEnv();

BetaMessage message = client.beta().messages().create(
    MessageCreateParams.builder()
        .model(Model.CLAUDE_OPUS_5_6)
        .maxTokens(1024L)
        .addBeta(AnthropicBeta.CONTEXT_MANAGEMENT_2025_06_27)
        .addUserMessage("Hello, Claude")
        .build());
```

The two parts do different jobs. The `beta()` method gives access to the beta API, and `.addBeta()` names the feature to enable for this request. Because the tracer provider is in place, this request produces a span.

**On reading.** The result arrives as a `BetaMessage`. The SDK's types describe the documented API, but a response may hold properties that are undocumented or that the installed version does not yet support. The `_additionalProperties()` method gives access to undocumented response properties, so the application can read them without a typed accessor.